To stop re-uploading long chats, the developer of an IT helpdesk bot wrote a wrapper class. It adds a header, decides whether a turn is the first, removes the instructions and tool definitions from later turns, and tracks the history. The class keeps growing bugs.

The wrapper duplicates the SDK thread helper for message threads, a beta Claude Messages API feature that keeps a conversation on the server for a short time. The helper is preferred over sending the `thread` field by hand. It adds the `message-threads-2026-08-12` beta header, creates the thread on the first turn, leaves `system` and `tools` out of continue requests, and keeps the full conversation in memory.

In Python (`anthropic` 2.2.0 or later), `client.beta.messages.thread(...)` creates the helper and `thread.send(...)` sends each turn. TypeScript, Go, Java, C#, PHP and Ruby have helpers too.